**Q: I'm one of several admins in our Claude Enterprise org. I assumed any of us could mint a key for the Claude Tag API, but I can't. What am I missing?**

The key for the Claude Tag API (the beta API for managing Claude in Slack channels, on Claude Enterprise plans) can be created only by your organization's primary owner. They create it in claude.ai under **Organization settings > API** (`https://claude.ai/admin-settings/api-access`) and give it two scopes: `read:claude_tag` and `write:claude_tag`.

Be careful about sharing it afterwards. The `write:claude_tag` scope does more than edit channel settings: a key with it can also change credentials and network access, and it can delete a channel's data. Keep the number of people who hold such a key small.